**We do dozens of NDAs a week and I paste our review rules into Claude every single time. Is there a way to make it remember them?**

Yes, use a Project in Claude. A Project gives Claude persistent context: you upload your playbook, templates and term lists once, and Claude references them automatically in every conversation within that Project. You no longer need to restate your review standards for each contract. This fits high-volume legal work especially well, such as a firm handling about 30 NDAs a week, where playbooks sit in shared drives and consistency across reviews matters. The materials apply to conversations inside the Project, so start each review there.